Reviewing his weekly rollup, the only lawyer at a software company sees the words "Hold not issued on active litigation" for a contract dispute. He wonders whether the same tool that raised the warning will fix it.

Two skills share this work in the litigation-legal plugin of Anthropic's claude-for-legal repository. The `portfolio-status` skill raises that flag. The `legal-hold` skill is what resolves it, by writing the legal hold, the notice that tells employees to preserve relevant documents.

He runs `/legal-hold` with the matter's slug, its short identifier, and the `--issue` flag. The skill captures scope, custodians, date range and systems, drafts `legal-hold-v1.docx`, and updates the `legal_hold` fields in the matter log, `_log.yaml`. It shows him the draft notice and the log diff, and asks for confirmation before writing.